**I use git worktrees heavily. If our Claude Code plugin marketplace is a relative local path, does each worktree load its own copy?**

No, they all share one. A marketplace is the catalog Claude Code installs plugins from, and it can be declared with a local `directory` or `file` source. When that source uses a relative path, Claude Code resolves the path against your repository's main checkout.

Starting Claude Code inside a git worktree doesn't change the resolution. The path keeps pointing at the main checkout rather than at the worktree you launched from, so every worktree of the repository ends up at the same marketplace location. If you expected a marketplace file inside a worktree to be picked up and it wasn't, look at the copy in the main checkout, because that is the one in use.